**Q: Out of curiosity, where did MCP's icon design come from? I remember seeing a couple of separate pull requests about it.**

Your memory is right. The Model Context Protocol proposal SEP-973 (created 2025-07-15) merged the changes from PR #417 and PR #862 into a single, cohesive enhancement, consolidating community feedback along the way. Its design builds on prior work in web manifests. One deliberate choice was flexible icon sizing: the proposal supports multiple sizes, such as `48x48`, `96x96`, or `any` for vector formats, in order to accommodate the different user interface needs of clients. The authoring rationale also kept both new fields, `icons` and `websiteUrl`, optional so that existing implementations stayed fully compatible.